**Is a full train/validation/test split mandatory for hill-climbing a Claude app's eval?**

It isn't. The split depends on how many cases your eval has, and the guideline is to pick the lightest structure that gives a held-out number you can trust. Held-out means scored on cases that the analyzer, which reads transcripts to propose changes, never opened. The default is a two-way train/test split. With a large set of about 150 cases or more, a third validation slice is optional, and for most evals the bookkeeping isn't worth it. A small set, or a cross-case metric such as ranking, isn't split: score everything, use repeated runs to tighten noise, and label the scores as directional.